**The life of a response template, stage by stage**

The legal-response skill (`/legal-response`) in Anthropic's Legal Productivity Plugin describes seven stages that a response template passes through.

1. **Creation.** The template is drafted from best practices and team input. For new templates, the skill's Template Creation Guide has Claude lead the user through six steps: defining the use case, identifying required elements, defining variables, drafting the template, defining escalation triggers and adding metadata.
2. **Review.** The legal team examines the content and approves it.
3. **Publication.** The template joins the template library together with its metadata.
4. **Use.** Responses are generated from it.
5. **Feedback.** Cases in which the template was modified during use are tracked, because they reveal opportunities to improve it.
6. **Update.** A change in laws, policies or best practices prompts a revision.
7. **Retirement.** A template that no longer applies is archived.

The skill also says how templates should be stored. They are grouped by category and maintained in the team's local settings, and each one should have eight parts. The category states the type of inquiry addressed, and the template name is a descriptive identifier. The use case says when the template is appropriate, while the escalation triggers say when it should not be used. Required variables list the information to customize on every use, and the template body holds the response text with placeholders. Follow-up actions give the standard steps after sending. The last reviewed date records when the template was last verified for accuracy.